A privacy counsel reviews the open policy shortfalls in her area and then faces the usual question of what to do next. She wants options that fit what she just read, and she wants the choice to remain hers.

The gap-surfacer skill in the regulatory-legal plugin of Anthropic's claude-for-legal repository tells Claude to end with a next-steps decision tree, following the `## Outputs` part of the plugin's CLAUDE.md configuration file. The tree has five default branches:

- draft the X
- escalate
- get more facts
- watch and wait
- something else

The skill describes these as "a starting point, not a lock-in." Claude is told to customize the options to what the skill just produced, so the branches she sees should reflect her own results. The decision stays with her. In the skill's words, "The tree is the output; the lawyer picks."